**I'm new to plugins. Is it true I can start MCP Server Dev's guided workflow just by asking in plain English, without remembering a command?**

Yes. Asking "help me build an MCP server" starts the guided workflow of the MCP Server Dev plugin for Claude. If you prefer a command, invoke the plugin's entry skill directly:

```
/mcp-server-dev:build-mcp-server
```

Both routes start the guided workflow for building an MCP (Model Context Protocol) server. The `build-mcp-server` skill begins by questioning you about your use case, then recommends a deployment model, selects a tool-design pattern, picks a framework, and scaffolds the project.